**Q: Before I write any real code, could someone give me a curl command to pull a single memory version from the Claude API?**

This calls the beta Retrieve a Memory Version endpoint on `api.anthropic.com`:

```bash
curl https://api.anthropic.com/v1/memory_stores/$MEMORY_STORE_ID/memory_versions/$MEMORY_VERSION_ID \
    -H 'anthropic-version: 2026-10-21' \
    -H 'anthropic-beta: agent-memory-2026-07-22' \
    -H "Authorization: Bearer $ANTHROPIC_API_KEY"
```

Set three environment variables first. `MEMORY_STORE_ID` is the `memstore_...` ID of the store that holds the version, `MEMORY_VERSION_ID` is the `memver_...` ID of the version, and `ANTHROPIC_API_KEY` is your key, sent as a bearer token. You get back one memory version, which is a single recorded change in a memory's history. Retrieve operations default to the `full` view, so `content` is included, though it is `null` for a redacted version.